An independent IT consultant needs to nudge a long-standing client about an unpaid bill and isn't sure what the email should contain. The sample gentle reminder in the invoice-chase skill of Anthropic's Small Business plugin gives a full layout. Its subject line reads "Quick reminder: Invoice #1042 for USD 1,200," so the number and amount appear before the email is opened. The body repeats the invoice number and amount, gives the due date, April 9, and says "I haven't seen payment come through yet." Next comes an online payment link, labeled "Pay Invoice #1042 — USD 1,200." The email closes with "Thanks so much, and let me know if anything looks off on the invoice," followed by the owner's name. The consultant substitutes his own invoice number, amount, due date and link.